The `configs` array, spelled `Configs` in the C# and Go SDKs, adjusts individual tools within `agent_toolset_20260401`, the built-in toolset of Claude Managed Agents (beta). It can disable a tool or override that tool's settings. Each entry is identified by `name` (`Name` in C# and Go), which holds a built-in tool name such as `bash` or `web_fetch`. An optional `type` field (`Type` in C# and Go) takes the same value as `name`:

```json
{
  "type": "agent_toolset_20260401",
  "configs": [
    { "name": "web_fetch", "type": "web_fetch", "enabled": false }
  ]
}
```